Oluwaseun's support-desk agent uses tools from several MCP (Model Context Protocol) servers. His approval screen should name the server behind each request, so he has been splitting tool names on underscores. That trick can't tell him where a server was configured.

On TypeScript Agent SDK v0.3.274 or later, the `canUseTool` permission callback receives an `mcpServer` option for any `mcp__*` tool. Its shape is `{ name: string; source: string }`: the MCP server that serves the tool, and where that server's definition came from. It is absent for other tools.

```typescript
import type { CanUseTool } from "@anthropic-ai/claude-agent-sdk";

// confirmCall is the app's own function
const canUseTool: CanUseTool = async (toolName, input, { mcpServer }) => {
  const label = mcpServer
    ? `${toolName} from ${mcpServer.name} (${mcpServer.source})`
    : toolName;
  return (await confirmCall(label, input))
    ? { behavior: "allow" }
    : { behavior: "deny", message: "Declined." };
};
```